Calendar reminders run Oskar's week. One tells him to look over pull requests each morning, another to find out why the nightly build broke, and a third to check dependencies on Fridays. He does each job by hand when the reminder fires.

Claude Code can run on a schedule to automate repeating work of this kind: morning PR reviews, overnight CI failure analysis, weekly dependency audits, or syncing docs after PRs merge. Oskar has three options to choose from:

- **Cloud scheduled tasks** run in the cloud and continue when his computer is off.
- **Desktop scheduled tasks** run on his machine, with direct access to local files and tools.
- **`/loop`** repeats a prompt within a CLI session for quick polling.